Every Monday, the head of a help desk at a travel booking company finds a long queue of unsorted requests. Some need routing, some are complicated questions that depend on background details, and some take several steps to resolve. He also cares that replies do not sound cold.

Customer support is one of the use cases on Anthropic's Claude in Microsoft Foundry page. Anthropic says Claude can handle three kinds of support work: ticket triage, which means sorting incoming requests; on-demand complex inquiries, using rich context awareness; and multi-step support workflows. According to Anthropic, Claude does all of these with conversational responses and a warm tone. The three kinds correspond to the three piles in his queue, and the description of tone speaks to his concern about how the replies read.